Meeting data and transcript fragments can be brought into Claude through `get_meetings`, `get_meetings_for_entity` and `get_transcript_fragments`. For entity fields and their values, the corresponding tools are `get_entity_fields` and `get_entity_field_values`. Both sets belong to the Affinity plugin in the Claude marketplace, which lists meeting prep among its uses.